**Q: I manage a team at an investment firm and I'm unsure when to let Claude take on more of a process. How does Anthropic suggest deciding?**

Anthropic's guide "The AI Investment Firm" says that firms hand work to Claude in stages, and it ties each handover to evals, which are evaluations of the agent's work. A process moves to the next stage once the evals indicate that the agent's work has met the standard set by the owner. The owner therefore defines the bar, and the evals show whether it has been reached. The guide applies this to each process, and its maturity curve has firms build the evals from the team's real work.